The internal-comms skill is one of the skills in Anthropic's GitHub repository anthropics/skills, where its instructions are kept in the file skills/internal-comms/SKILL.md. A skill, as the repository's README defines it, is a folder of instructions, scripts and resources that Claude loads dynamically to improve performance on specialized tasks. This one is a set of resources for writing all kinds of internal communications. Its description, written in the user's voice, says that it helps with such writing "using the formats that my company likes to use."